**The Claude Enterprise Spend Limits API returns spend per member, so I figured I'd use it as our usage reporting backend. Good plan?**

It's the wrong tool for that job. The spend figure the Spend Limits API gives for each member is period-to-date spend, the amount accrued since the current limit period began, and it is meant as informational. For usage and cost reporting, whether per user or grouped into time buckets, use the Analytics APIs or the Usage and Cost Analytics API. Keep the Spend Limits API for managing limits in a Claude Enterprise organization: reading each member's effective limit, setting or clearing a per-user override, and approving or denying requests for a higher limit.